Lars is writing a Windows webinar viewer. Some customers only want the presenter's slides displayed, while one wants the frames themselves for custom processing. He needs to know when to attach and which route serves each customer.

With the Zoom Video SDK for Windows, the Zoom plugin in Anthropic's knowledge-work-plugins repository subscribes when the share status is `ZoomVideoSDKShareStatus_Start` or `ZoomVideoSDKShareStatus_Resume`. The `pShareAction` object arrives in the `onUserShareStatusChanged` callback and offers two routes. The Canvas API has the SDK render into the app's window. The Raw Data Pipe delivers frames to the app's delegate, and the app renders them itself.

```cpp
if (status == ZoomVideoSDKShareStatus_Start || 
    status == ZoomVideoSDKShareStatus_Resume) {
    IZoomVideoSDKCanvas* shareCanvas = pShareAction->getShareCanvas();
    if (shareCanvas) {
        shareCanvas->subscribeWithView(shareHwnd, ZoomVideoSDKVideoAspect_Original);
    }
    // OR Raw Data Pipe (self-rendered)
    // IZoomVideoSDKRawDataPipe* sharePipe = pShareAction->getSharePipe();
    // sharePipe->subscribe(ZoomVideoSDKResolution_720P, myDelegate);
}
```

Lars uses the canvas for plain display and the pipe for processing.